`failed` is the claude.ai Security posture result for a control (a recommended setting or practice) that does not meet its recommended value. It is also the result when a person has attested the control as Failed, using the attestation value `control_failed`. The Compliance API's current-results endpoint adds one more case: in its response, an automatic control whose check fails is `failed` even if someone attested it as Completed (`completed`). An attestation is a person's recorded statement of how the organization stands on the control.